# Decision Guide: Is This Copy Ready to Ship?

A review by the marketing-claims-review skill (product-legal plugin, Anthropic's claude-for-legal repository) carries a "Ready to ship" verdict. These questions show how to act on it.

**Which verdict came back?** There are three: Yes, With changes below, and No — rewrite needed. The second and third are review calls and not approvals, so they pass without any gate.

**Is the configured role Non-lawyer?** If so, the skill instructs Claude to hold back "Ready to ship: Yes" until the user explicitly confirms that an attorney has reviewed the matter. The skill's reasoning is that approving a claim for publication is a legal act. Without that review, Claude is to generate a one-page brief to bring to an attorney.

**Does the copy say "Guaranteed"?** Keep the word only if the company really offers a guarantee with terms. The skill warns that it creates warranty exposure.

**Is evidence still missing?** Read the "Substantiation needed before ship" table, which names each claim, the data required and whether the PM, the data team or engineering should provide it.

**Are you relying on a cited rule?** The review's citation check states that the FTC rules, NAD decisions, state UDAP statutes, sector regulations and platform policies it cites came from an AI model and are unverified. Confirm them in Westlaw, CourtListener or a similar legal research tool, and begin with those tagged `verify`, which are more likely to be fabricated.

**What form will the revision take?** A tweet, headline, tagline, short ad or other asset under 50 words comes back as finished, pasteable text. An asset over 50 but under 300 words comes back revised with fixes inline. One of 300 words or more comes back as a bulleted diff.